Carla, a policy analyst, signed in to Claude for Government on the web and was sent to her agency's login page as usual. A minute later she connected Claude Desktop, and this time the agency login page never appeared. She files a help desk ticket asking if something is broken.

What she saw is expected. After single sign-on is connected in Claude for Government, sign-ins are redirected to the agency's identity provider, the system that authenticates employees. There is one exception: a second sign-in from the same browser within a few minutes may not be redirected again. Connecting Claude Desktop right after signing in on the web is exactly such a case. The help desk can tell Carla that the missing redirect doesn't mean single sign-on has stopped working.